The Anthropic Python SDK's `messages.create` method can fill the Claude prompt cache ahead of user traffic, which is called pre-warming. Pass `max_tokens=0`, mark the system block with `cache_control`, and include a placeholder user message. Any string with non-whitespace content works as the placeholder; the model reads it but never answers it.

```python
client = anthropic.Anthropic()

prewarm = client.messages.create(
    model="claude-opus-5-6",
    max_tokens=0,
    system=[
        {
            "type": "text",
            "text": "You are an expert software engineer with deep knowledge of distributed systems...",
            "cache_control": {"type": "ephemeral"},
        }
    ],
    messages=[{"role": "user", "content": "warmup"}],
)
print(prewarm.stop_reason)  # "max_tokens"
print(prewarm.content)  # []
```